**`/contact_center/engagements/{engagementId}` in the Zoom Contact Center API**

This path addresses one engagement by its ID and supports two methods. GET retrieves the engagement through `getEngagement`, and PATCH updates it through `updateEngagement`. Both belong to the Engagements tag, which has 8 operations in the partner-built Zoom plugin's reference (anthropics/knowledge-work-plugins). None of those 8 is a DELETE.

```
GET   /contact_center/engagements/{engagementId}   getEngagement
PATCH /contact_center/engagements/{engagementId}   updateEngagement
```